Where a refusal's credit token is tied to caller identity instead of a workspace, the beta header list for fallback credit is also the short one. Fallback credit is the Messages API beta that makes retrying a refused Claude request on another model cost less. The platforms concerned are Claude Models on Google Cloud (Google managed), Amazon Bedrock and Amazon Bedrock (bedrock-runtime). No `server-side-fallback-*` header is listed for them, which leaves `fallback-credit-2026-07-01` or `fallback-credit-2026-06-01`.